**Telling the user's words from Claude's in a message history**

When a conversation history is sent to Claude through the Anthropic API, every entry has to show whether it came from the user or was one of Claude's previous answers. In Python, each entry is a dictionary that pairs the wording with a speaker label:

```python
user_message = {"role": "user", "content": text}
assistant_message = {"role": "assistant", "content": text}
```

Here `text` is the wording of the message, stored under the `content` key. The speaker label is the `role` key, set to `"user"` for the person and `"assistant"` for Claude.